**Our MCP server is on an old Java MCP SDK. Any known trouble with Claude Code's elicitation capability?**

Yes, if the version is 0.17.0 or earlier. A server built on Java MCP SDK 0.17.0 or earlier can refuse a capability declaration that contains `form` and `url`. Elicitation lets a server request input from the user mid-task, and Claude Code announces support for both form mode and URL mode with `elicitation: {form: {}, url: {}}`.

Claude Code sends that declaration on connections using protocol revision 2026-07-28. From v2.1.287, it also sends it on earlier-revision connections (2025-11-25 and older) to stdio, `sse`, `http`, and `ws` servers in a user's MCP configuration. If your Java server refuses it, look up "MCP server rejected the elicitation capability" in the Claude Code documentation.